`defer stream.Close()` is the line that directly follows `client.Messages.NewStreaming(...)` in the streaming pattern of the Claude API Go SDK. After it comes a `for stream.Next()` loop, and the body of that loop calls `stream.Current()` to get the event for the present iteration. Events are therefore handled one at a time, and `stream.Err()` is checked once the loop is done.

```go
stream := client.Messages.NewStreaming(ctx, params)
defer stream.Close()

for stream.Next() {
    event := stream.Current()
    fmt.Println(event)
}
if err := stream.Err(); err != nil {
    log.Fatal(err)
}
```